A ClickHouse Cloud user who wants to look at ClickPipe configurations can ask Claude to inspect them in the course of a conversation. The matching tool names are `list_clickpipes`, in the plural, and `get_clickpipe`, in the singular. Both are part of the ClickHouse connector, the Claude marketplace entry that gives Claude a connection to the user's ClickHouse Cloud databases.